Amara's team reaches Claude with AWS credentials, and she needs to adapt a sample keep-alive request that was written for an Anthropic API key. On Claude Platform on AWS, the Record Heartbeat endpoint, which maintains the lease on a work item in a self-hosted sandbox environment, uses a regional host and SigV4 signing:

```bash
curl https://aws-external-anthropic.$AWS_REGION.api.aws/v1/environments/$ENVIRONMENT_ID/work/$WORK_ID/heartbeat \
    -X POST \
    -H 'anthropic-version: 2026-10-21' \
    -H 'anthropic-beta: managed-agents-2026-04-01' \
    --aws-sigv4 "aws:amz:$AWS_REGION:aws-external-anthropic" \
    --user "$AWS_ACCESS_KEY_ID:$AWS_SECRET_ACCESS_KEY" \
    -H "x-amz-security-token: $AWS_SESSION_TOKEN" \
    -H "anthropic-workspace-id: $ANTHROPIC_AWS_WORKSPACE_ID"
```

The access key pair goes in `--user`, the session token in `x-amz-security-token`, and the workspace ID in `anthropic-workspace-id`. The version and Managed Agents beta headers are sent as well. Amara can treat this command as a reference, because the pre-built environment worker in the SDKs and CLI calls the endpoint without her involvement.